`~~calendar` and `~~email` are two connector placeholders in Anthropic's product-management plugin (anthropics/knowledge-work-plugins), each standing for the tool a user connects in that category. The included MCP server for `~~calendar` is Google Calendar, and the included one for `~~email` is Gmail. Microsoft 365 is listed as the other option for both categories.